**Q: We build a product on Claude and some of our customers bring their own KMS keys. How do we tie a key to a specific customer in Terraform?**

Set `user_profile_id` on the `anthropic_external_key` resource in the Anthropic Terraform provider. That resource manages a CMEK external key config in your organization, and this argument takes the ID of a user profile to bind the key to. A user profile represents one of your customers, so a customer's key gets bound to that customer's profile.

The binding has two consequences. A bound key can only be attached to a Workspace that has the same user profile, and the binding cannot be changed later. A key for a different user profile needs its own `anthropic_external_key` resource.